An engineering director is sorting staff into two lists before a Claude purchase: developers who will write code with Claude, and everyone else who will only chat. He assumes that each group needs its own kind of license.

For a new purchase of the Claude Enterprise plan, that sorting is unnecessary, because the plan uses one seat type. It is priced per user per month and billed annually, and it gives every user Claude on web, desktop, and mobile, along with Claude Code and Cowork. He only needs a headcount. Usage is charged separately at standard API rates, and Anthropic can change prices and plans at its discretion.

Some existing organizations still use Chat and Chat + Claude Code seats, or Standard and Premium seats, and those plans have their own details.